**Worked example: capital calls, unfunded commitment and a missing threshold**

Suppose an advisor runs the alts-brief skill from Anthropic's Claude for Financial Advisors plugin for a household holding several private funds. The platforms return positions, a cash balance, an upcoming capital call (a fund's request for committed money) and a target allocation to alternatives from the investment policy statement (IPS). The advisor has given no cash threshold and has not said how the firm treats unfunded commitment, the pledged amount not yet called.

*Cash.* The skill has Claude compare the upcoming call with current cash and show the comparison. The absent threshold does not excuse skipping the flag or measuring against no buffer. Claude states the buffer it assumed as a figure, tests whether the call would pull cash below it, and saves a question about the advisor's own threshold for the close.

*Target.* Next comes alts as a share of household assets under management, set against the IPS target. If a platform reports that percentage, Claude prefers it to its own arithmetic. It records where the target came from and flags meaningful drift, whether the household is over or under.

*Basis.* The brief says whether the share rests on net asset value (NAV) alone or on NAV plus unfunded, because the choice materially changes the result.

*Two kinds of concentration.* One check looks for a single manager, strategy or vintage year with an outsized share of the alts book. The other names the fund carrying the largest share of remaining unfunded commitment, which the skill calls the likeliest source of the next call and the one to watch against cash.

*Close.* Two questions go to the advisor: what cash threshold to apply, and whether the firm counts unfunded commitment toward the target.